Before his team changes how it builds features, Tomás, the engineering lead at a small language-tutoring company, has a question. His developers use Claude Code and Supabase, they branch their code as they work, and he wants to know whether they can branch the database as well.

The Supabase plugin for Claude Code offers database branching for development workflows. The condition Tomás needs to note is that the plugin's listing in the Claude plugin marketplace describes this feature as experimental, in the phrase "experimental database branching for development workflows". Branching is the only key feature in that list carrying the label; SQL query execution, table design with migration tracking, log retrieval and Edge Function deployment appear without it. Tomás can tell his team that branching is available through the plugin and that it is experimental.